# Walkthrough: permission prompts and script traces in Claude for M365

This walkthrough follows the telemetry that the Claude for M365 add-ins produce around a permission prompt and an Office.js script, using the Excel add-in's chat as the setting.

1. **A prompt appears in the conversation.** A metric sent to Anthropic counts it. Its labels give the pane's height and the conversation's height as pixel ranges, how much of the heading and buttons is in view, and how the buttons are arranged. One label marks a more sensitive prompt, meaning it shows a tool's input, carries a security warning, or lists a destructive operation, a security-flagged operation, or a mailbox search. The prompt's text is not sent.

2. **The user answers.** A second metric records the means: pointer input (mouse, finger, or pen), a key on one of the buttons, or a key elsewhere in the pane. It adds whether Enter was pressed during the prompt with no control in the pane focused. Usage events and other metrics carry none of this, nor the heights.

3. **The script is described on a diagnostic trace.** A field states whether the script Claude asked to run contains `.charts`. Some declined scripts are recorded as well.

4. **A tool call fails.** In any add-in, where the error reports them, the trace holds the Office API error code, from a fixed list or `other`, and whether the error came from a chart object. Script and error text stay out of these fields.

5. **The trace is delivered.** It goes wherever the add-in's other traces go. If an administrator-managed settings document names a collector, that collector also finds these fields on log records, even when traces are off. Field names are in the `agent.tool_execution` table for the custom OpenTelemetry collector.